A graduate student who maintains his lab's analysis scripts set Claude Code to repeat a task, and it kept going long after he expected it to end. He wants to know how to repair that, and he would like working examples to try on his own code.

Both needs are covered in "Startup Builds: Getting Started with Loops," an Anthropic webinar on loops in Claude Code that is available on demand on claude.com. Among its listed topics is how to fix a loop that won't stop. The session, which features Mark Nowicki of Anthropic's Applied AI team, also offers recipes to take home. In the words of its description, "You’ll leave with runnable loop recipes you can rerun on your own codebase the next day." For the student, that codebase is the lab's scripts.